**Someone on my team says legacy models can be switched off any day, so Claude Opus 5 could vanish next week. True?**

No. Claude Opus 5 (`claude-opus-5` on the Claude API) has a stated retirement commitment: not sooner than July 24, 2027. That is one year after its release on July 24, 2026. Read the wording carefully, because the date is the earliest point at which retirement can happen and not an announced shutdown day. The model's status is Active (legacy), and it is still available. For planning, treat July 24, 2027 as the date up to which you're covered, and consider moving to Claude Opus 5.6, the current Opus model.